Git and the local filesystem are two places from which Claude's latest models work well with state, according to Anthropic's prompting guidance for current models (including Claude 4.6 and later models and Claude Haiku 4.5). These models perform especially well at tracking state across multiple sessions with git, and they are extremely effective at discovering state from local files. The filesystem skill affects one design choice: when a context window is cleared, beginning a brand new window can in some cases be preferable to compaction.